After a redeploy, an infrastructure assistant sits silent. Just before the restart, its agent paused to get approval for a tool call, and the new Java process, which skips everything in the history, never replied.

Reconnecting to a Claude Managed Agents session does not remove the duty to answer paused calls. Each tool call event carries an evaluated permission, and `ask` means it waits for the client's decision. While listing history, find any `ask` call that has no confirmation and no result, and answer it just like a live one. In the Anthropic Java SDK (beta sessions API), the answer is a tool confirmation event carrying the call's ID:

```java
client.beta().sessions().events().send(session.id(), EventSendParams.builder()
    .addEvent(BetaManagedAgentsUserToolConfirmationEventParams.builder()
        .toolUseId(toolUseId)
        .result(BetaManagedAgentsUserToolConfirmationEventParams.Result.ALLOW)
        .build())
    .build());
```

Send `Result.DENY` to refuse. A person or the application's own rule makes the choice, and an unattended client should deny.